Label deference is an LLM-judge bias named in the audit checklist of Anthropic's eval-audit-and-sweep skill (`references/audit.md` in the cwc-workshops GitHub repository). The checklist says that models used to grade an eval's outputs defer to whatever is framed as authoritative, regardless of its quality. Claude's job under this check is to confirm that the judge is not told which response is the "reference," "baseline," or "human" answer.